# Header Order in the Zoom Video SDK for Windows

The Zoom plugin in Anthropic's knowledge-work-plugins GitHub repository (`partner-built/zoom-plugin`) carries a Build Errors Guide in its video-sdk skill. The guide lists common build errors met with the Zoom Video SDK for Windows and the fix for each. It opens with include order, which it marks as critical because the SDK's headers have dependency issues.

The order is exact. `<windows.h>` must be first and `<cstdint>` must be second, because it supplies `uint32_t`. Standard library headers follow, and the four SDK headers come last:

```cpp
#include <windows.h>           // MUST be first
#include <cstdint>             // MUST be second (for uint32_t)

// Standard library
#include <iostream>
#include <string>
#include <vector>
#include <map>
#include <fstream>
#include <thread>

// SDK headers
#include "zoom_video_sdk_api.h"
#include "zoom_video_sdk_interface.h"
#include "zoom_video_sdk_delegate_interface.h"
#include "zoom_sdk_raw_data_def.h"    // For YUVRawDataI420
```

Three compiler errors in the guide trace back to lines in this list.

The first is `error C2039: 'uint32_t': is not a member of 'std'`. The SDK headers use `uint32_t` but do not include `<cstdint>` themselves, so the project adds that include after `<windows.h>` and ahead of the SDK headers.

The second is `error C2065: 'YUVRawDataI420': undeclared identifier`. Some headers only forward-declare this class, meaning they name it without defining it. Including the raw data definition header, `zoom_sdk_raw_data_def.h`, resolves the error.

The third is `error C2027: use of undefined type 'ZOOMVIDEOSDK_NAMESPACE::IZoomVideoSDK'`, which comes from a missing include or a missing namespace. The fix includes the interface header and then brings in the namespace in one of two ways:

```cpp
#include "zoom_video_sdk_interface.h"

// Use namespace
using namespace ZOOMVIDEOSDK_NAMESPACE;
// Or
USING_ZOOM_VIDEO_SDK_NAMESPACE
```